**Edge case study: the backup step returned `None`**

A Python handler for Claude's text editor tool (`str_replace_based_edit_tool`, type `text_editor_20250728` for Claude 4 and later models) calls this helper ahead of each modification:

```python
def backup_file(file_path, backup_dir):
    """Create a backup of a file before editing."""
    # Keep backup_dir outside the directories that Claude can edit
    backup_name = f"{uuid.uuid4()}-{os.path.basename(file_path)}"
    if os.path.exists(file_path):
        return shutil.copy(file_path, os.path.join(backup_dir, backup_name))
    return None
```

For an existing file, the helper builds a name from a UUID, a hyphen and the base name, copies the file into `backup_dir`, and returns the result of `shutil.copy`. A return value of `None` means that `os.path.exists(file_path)` was false and no copy was made.

The helper tells Claude nothing about this, so the handler has to. An attempt to view or modify a file that does not exist should be answered with an error result:

```json
{
  "role": "user",
  "content": [
    {
      "type": "tool_result",
      "tool_use_id": "toolu_01A09q90qw90lq917835lq9",
      "content": "Error: File not found",
      "is_error": true
    }
  ]
}
```

All failures of the tool travel in this envelope: a user message, a `tool_result` block, the `tool_use_id` of the call being answered, the error text and `"is_error": true`. Between one kind of failure and another, the wording in `content` is what differs.

A neighbouring case is a path that the application lacks permission to use. When permissions stand in the way of creating, reading or modifying a file, the handler keeps the same structure and returns a message such as "Error: Permission denied. Cannot write to file."